The `/legal-hold` skill in Anthropic's `litigation-legal` plugin generates a 1-page brief when a non-lawyer user has not had an attorney review a hold. The brief covers the matter and trigger, the proposed scope and custodians, the forum-specific preservation rule, known spoliation exposure, what could go wrong (too broad or too narrow), and what to ask the attorney. For finding a lawyer, the skill names the professional regulator's referral service as the fastest starting point, such as the state bar in the US or the SRA/Bar Standards Board in England & Wales.